Some approval requests in a bike-share operations console show up and others never do. The developer looks at the handler and finds that it listens for `agent.tool_use` and nothing else, while the agent also has MCP tools and a custom tool of the team's own.

In Claude Managed Agents, a request for a permission decision can arrive on three event types: `agent.tool_use`, `agent.mcp_tool_use` and `agent.custom_tool_use`. Any of them may carry `evaluated_permission === 'ask'`, meaning the call waits for the client's `user.tool_confirmation`. The handler should test all three, as in this TypeScript SDK loop, where `approve()` is the console's own function:

```ts
for await (const event of stream) {
  if (
    (event.type === 'agent.tool_use' || event.type === 'agent.mcp_tool_use' || event.type === 'agent.custom_tool_use') &&
    event.evaluated_permission === 'ask'
  ) {
    await client.beta.sessions.events.send(session.id, {
      events: [{
        type: 'user.tool_confirmation',
        tool_use_id: event.id,
        result: (await approve(event)) ? 'allow' : 'deny',
      }],
    })
  }
}
```

An allowed custom tool call still has to be run by the client.